**Pairing session: a new teammate learns explicit cache breakpoints in the Claude Messages API**

*Noor:* Our research assistant has two tools, `search_documents` and `get_document`. For prompt caching, do I put `cache_control` on both?

*Tomas:* Only on the last one in `tools`. Each marker is a cache breakpoint, and one on the final tool caches every definition up to and including it. It sits beside the other fields:

```json
{
  "name": "get_document",
  "description": "Retrieve a specific document by ID",
  "input_schema": {
    "type": "object",
    "properties": {"doc_id": {"type": "string", "description": "Document ID"}},
    "required": ["doc_id"]
  },
  "cache_control": {"type": "ephemeral"}
}
```

*Noor:* Would a second marker matter?

*Tomas:* A request gets four breakpoints, and we have a use for each. After the tools come the reusable instructions, the knowledge base documents we retrieve as RAG context, and the conversation history. Each part becomes its own cache segment.

*Noor:* When the user asks a follow-up, do I tell the API which cached entry to resume from?

*Tomas:* No. The system looks for the longest sequence of blocks it cached previously and uses that automatically. The chat keeps its context, and the same information isn't processed over again.

*Noor:* So how many segments does a follow-up reuse?

*Tomas:* All four, provided you append the turn and leave earlier content alone.

*Noor:* And if we change the conversation itself, say by starting on another topic with different messages?

*Tomas:* With identical tools, instructions and documents, the first three segments are reused, and the conversation segment is invalidated.